Norwegian Bank Investment Management (NBIM), manager of Norway's sovereign wealth fund, saw measurable results from its AI transformation with Claude within the first year, according to Anthropic's financial services guide to building autonomous AI agents. Among the results the guide lists is a 20% efficiency improvement, achieved by June. NBIM's goal for the program had been 20% efficiency gains across all operations.